**Q: A colleague says the outbound calling exception rules under Zoom's `phone:master` scope exist only at the account level. True?**

Your colleague has it wrong. The scope reference in the partner-built Zoom plugin of Anthropic's knowledge-work-plugins repository shows outbound calling exception rule APIs at four levels under the classic OAuth scope `phone:master`: account, site, user and common area. Examples are Add account level outbound calling exception rule, Update site level outbound calling exception rule, Delete user level outbound calling exception rule and List common area level outbound calling exception rules. Related APIs in the same scope handle outbound calling countries and regions, such as Get site level outbound calling countries and regions, and customized outbound caller ID phone numbers, such as Add customized outbound caller ID phone numbers.